**Finding a mabl MCP server tool by its verb**

The mabl plugin on the claude.com marketplace is the MCP server for mabl, which its listing describes as a test automation harness that closes the loop between application change and verified behavior. Each tool name on the server opens with a verb, so the verb is a practical starting point when looking for a tool.

**When the task is analysis,** look at the names that begin with `analyze_`: `analyze_mabl_failure`, `analyze_mabl_results`, and `analyze_test_impact`. The last of these does not contain "mabl" in its name.

**When the question is about a release,** the relevant name is `check_release_readiness`.

**When two versions need comparing,** choose by object. Flows have `compare_mabl_flow_versions`, and tests have `compare_mabl_test_versions`.

**When something needs changing,** the `edit_` tools apply. For a test, the names separate metadata (`edit_mabl_test_metadata`) from steps (`edit_mabl_test_steps`). A flow has `edit_mabl_flow_steps`. Data tables, environments, and plans have `edit_mabl_data_table`, `edit_mabl_environment`, and `edit_mabl_plan` respectively.

**When the task is an assignment,** two tools begin with `assign_` and differ only in their target: `assign_xray_to_mabl_plan` names a plan, and `assign_xray_to_mabl_test` names a test.

**When the task is an export,** the listed tool is `export_mabl_test_playwright`.

**When the current user is what matters,** the server lists `get_current_user`.